A timeline tool at a ski-resort operator draws each screening outage from Claude's audit log. The developer can plot where an outage starts, but the log then goes quiet and never marks the moment screening returned on its own.

Both gaps are how Inference hooks, the Claude Enterprise feature that gets verdicts from an AI security server, write to the Activity Feed. When sustained server failures trip the circuit breaker and enforcement stops, the feed gets one `inference_hooks_circuit_breaker_tripped` activity, provided the Compliance API is enabled. While the breaker stays tripped, no per-request Inference hooks activities are recorded, so that trip activity is the feed's record of the whole window. The breaker's automatic recovery isn't recorded in any mode.

The tool should treat the trip activity as the start marker, avoid reading the silence after it as a sign of health, and not wait for a recovery event.